# Whose Access Claude Uses When Claude Tag Queries Snowflake

Claude Tag lets members of an organization mention `@Claude` in a channel and get work done in a thread. Its Snowflake connector adds a data warehouse to that work. Once an admin has connected Snowflake, Claude can run read-only queries against the organization's warehouse in any channel where the connector is on, and a question about warehouse data can come back answered with a chart in the thread.

Three design choices shape how the access works.

**Claude has its own identity.** The connector signs in with a credential that belongs to Claude, not to the person who asked the question. It calls Snowflake's HTTP API, and it is separate from the personal connectors that members set up in claude.ai. A member's own claude.ai connector and the Claude Tag Snowflake connector are two different things.

**A Snowflake role sets the scope.** Before connecting, the admin creates a dedicated Snowflake user for the agent and gives it a read-only role. That role is scoped to the databases and schemas Claude should query. A team that wants answers about sales figures scopes the role to the schemas that hold those figures.

**The credential is applied outside the sandbox.** The Agent Proxy is the component that injects the Snowflake credential. It does this at the network boundary, which lies outside the sandbox.

These choices answer separate questions. The channels in which Claude can query Snowflake are the ones where the connector is on. The data it queries follows from the role on the dedicated Snowflake user.